A parser behind a job-board's résumé-feedback tool logs the health of several Amazon S3 buckets. It crashes on a freshly registered bucket while looking for a timestamp, and its author wants to know when those values exist.

In the Admin API for Enterprise Frontier Safeguards (EFS, beta) customer-owned storage, the `status` object carries `healthy` and `last_checked_at` when `status.type` is `available`, `active`, or `draining`. The first says whether the latest check passed; the second says when it ran. The parser shouldn't expect them for `pending_configuration`.

Three events set the fields: the bucket's activation, a pass of Anthropic's check before the bucket is attached as `safeguards_storage`, and, on Claude Platform, a daily check that reaches a result. A check with no result leaves both untouched, so `healthy` can remain `true` after the bucket stops working.